Under deadline, Jamal needs one group of tools in the Anthropic SDK for TypeScript to behave differently from the others. The quickest route he sees is a special case in the central toolset file, plus a setting that only his group would ever look at.

The repository's own rules in `REVIEW.md` of anthropics/anthropic-sdk-typescript call such a group a toolset family, and they name the file: `src/lib/internal/toolsets/core.ts`. Reviewers report two things there as Important, as well as functional bugs. One is a branch on one toolset family. The other is an option that only one family reads. The rule also says where the code should go: "That belongs in the family's own class or options type".

Jamal moves the special behavior into his family's class and declares the setting in that family's options type, leaving `core.ts` without either.